`stop_reason` is not a sufficient signal that a Claude API message thread reached its threshold compaction trigger (beta, `compact_20260112` edit). The API halts at the trigger whether or not it produced a summary. Without one, the `compaction` block has `content` equal to `null`, and `stop_reason` reads `"compaction"`, or `"refusal"` when safeguards blocked the summary. Nothing from that request is stored, so the usual thread steps for after a refusal don't apply. Search the response content for the block, as in this Python SDK check:

```python
block = next((b for b in response.content if b.type == "compaction"), None)
if block is not None and block.content is None:
    print("Trigger reached, but no summary was written")
```